`latest_version_id`, `served_version_id` and `served_version_pinned` report versions in a sample response from Get Plugin (`GET /v1/organizations/plugins/{plugin_id}`), the Claude API's Plugins API endpoint for Claude Enterprise organizations. The first two hold IDs that begin with `pluginver_`, and they can differ from each other. The third is a boolean. In this excerpt the two IDs are different and the boolean is `true`:

```json
{
  "latest_version_id": "pluginver_01KaZmQpRsTuVwXyZ2b4c6d8",
  "served_version_id": "pluginver_01K9wPcHd4Rm2Tx8Vq6Ln3Sb",
  "served_version_pinned": true
}
```